Ravi got his first report from Claude on where new screens depart from the design system. It has two problems for him: it is laid out differently from the reviews his engineers are used to, and he cannot tell which findings deserve a second look, so he rechecks all of them.

Two habits improve a drift report draft in Claude Cowork. For the layout, Ravi drops an example he likes, such as a past review, into the working folder that Claude reads from, and Claude matches its structure and voice. For the rechecking, he adds one phrase to his prompt:

```
flag anything you're not confident about
```

With uncertain findings marked, he knows where to look first when he reviews the draft.